Tight constraints at the orchestration level, paired with freedom to improvise when judgment is needed, form the core design principle behind one Claude-based cyber investigation agent. A rule like "always do X, Y, Z when investigating a domain" shows the constrained side. The team reached the principle in Claude Code, which it turned to after traditional agent frameworks, because the agent had to write code, run it, create tools on the fly, and engage with malicious domains. Anthropic's July 22, 2026 article names the team as Outtake and the agent as the Recon Agent.